A biology lab's analysis agent runs several scripts in one container on the lab's cluster. One script overwrites temporary files that another script left for later use, and the researcher goes looking for an Anthropic setting that would wall the runs off from one another.

Anthropic doesn't supply that separation for self-hosted sandboxes in Claude Managed Agents, which is in beta. Anthropic secures what it operates: session and work queue integrity, multitenant isolation, and agent-context minimization. Its security boundary ends at the sandbox. Inside that boundary, keeping one tool execution apart from another is entirely the responsibility of whoever hosts the sandbox.

The lab has to design that isolation itself. A starting point is the fact that tools run with whatever permissions the lab's process holds. Giving the process user least privilege, and mounting only the directories that the tools require, limits what any single execution can touch.